**Claude sent three browser tool calls in one response. Can I fire them off in parallel like I do with my other tools?**

No. With Claude's browser use tool (`browser_toolset_20260801`, a client toolset whose member tools your application runs in its own browser), a turn holding several member `tool_use` blocks is called a batch action. An example is `left_click`, then `type`, then `key`. The response looks the same as parallel tool use, but you must execute the blocks one after another in the order they appear, since typing a query depends on the click that focused the box. Afterward, send one `user` message containing a `tool_result` for every `tool_use`, matched by `tool_use_id`, with `"toolset_name": "browser"` on each. Leave any call unanswered and the Claude API rejects the next request.